**What "active" means for an MCP tunnel on Claude Platform**

An MCP tunnel on Claude Platform (research preview) is active when it has an active CA certificate and its tunnel stack, the cloudflared connector and proxy in your network, is connected. From then on, the upstream Model Context Protocol (MCP) servers are reachable from Claude Managed Agents and the Messages API. Tunnels created through the Claude Console are not available as connectors in claude.ai.